**Questions and answers: telling Claude Opus 5.6 that it was refused**

*Why does the model tell my users the refusal looks wrong?*
When a conversation continues and Claude Opus 5.6 learns that a safety classifier stopped its response, it might call the stop a mistake. Users can be left doubting whether the refusal was correct.

*What reduces those remarks?*
A note sent in a `user` message after the stopped response. It explains that a safety classifier caused the stop, not a tool or API error; that the remainder was withheld; and that unfinished tool calls never ran. It then instructs the model not to produce the content again even in other words, to assume the stop was right, and to tell the person that an automated safety check intervened, with no guessing at the reason.

*The stopped response contained tool calls. What happens to them?*
Each call that didn't run gets an error `tool_result` block, and those blocks go first in the `user` message that carries the note.

*What if I discarded the whole stopped response?*
Put the note in a `text` block at the end of your last `user` message instead.

*Does the note have side effects?*
Yes. Anthropic's tests showed less arguing from Claude Opus 5.6, along with a greater tendency to leave other parts of the stopped request incomplete.

*Will later turns go through?*
Not necessarily. Note or no note, a conversation retaining the refused request can draw another refusal until you reset its context.